Sofia is planning a large comparison of Claude API configurations for her claims agent and wants to avoid paying to test candidates that cannot win. The Claude latency optimization cookbook (November 2, 2026) pruned its own final multivariate test this way. Haiku 5.5 at low effort scored 90.4% on the baseline loop, too far below the 95% quality bar for a loop change such as prefetch or bigger pages to close the gap, so it was left out. Haiku 5.5 at medium and high effort stayed in. The notebook's Python filter looks like this, where `Sweep` and `Config` are its own helpers and `HAIKU` names the model:

```python
RACE = Sweep(
    "results/race.jsonl",
    Config,
    keep=lambda line: (line["model"], line["effort"]) != (HAIKU, "low"),
    stop=TIME_LIMIT,
)
```

Sofia can score each model and effort pair on her baseline loop first, then drop those far under her bar.